One operator using prompts in natural language can control millions of devices within seconds, according to Tanium Cloud's listing in the Claude Marketplace. That control spans security operations, exposure management and endpoint management, and the listing describes it as handing one person data, guidance and reach that previously required a whole team. The component credited with this is Tanium Atlas, which the listing calls Tanium's AI-powered intelligence layer.